Sending `"drop_block"` to the Claude API, or deleting thinking yourself, costs only the thinking of a kept turn. These are the remedies after your own code summarizes or cuts older turns on a model with preserved thinking, such as `claude-opus-5-6` or `claude-sonnet-5-6`, where the kept thinking would otherwise fail the prefix check because the messages before it are gone. Claude continues to read the turn itself, minus the thinking. The `"drop_block"` option relies on the `thinking-binding-controls-2026-08-01` beta.